Sofia's team installed a teammate's Claude Code mod, `other-mod`, that draws its own controls, and she wants her mod to react when those controls are used.

To hook another mod's controls, panes, or row above the prompt, a Claude Code mod passes a matcher containing `plugin`. A matcher is the filter object given as the second argument to `on`. The value is the other mod's name, written without its marketplace:

```javascript
on('ui.press', { plugin: 'other-mod' }, hook)
```

`hook` is Sofia's handler function. If she later wants to cover every mod rather than one, she writes an asterisk in place of the name:

```javascript
on('ui.press', { plugin: '*' }, hook)
```

The `{ plugin: '*' }` form requires Claude Code v2.1.323 or later; on earlier versions, a hook with that matcher didn't run.